# Version checklist: four changes to Claude Code's retry behavior

When two machines handle the same failure differently, compare their Claude Code versions against these thresholds.

| Version | Failure | Before that version | From that version |
| :- | :- | :- | :- |
| v2.1.228 | Failing Google Cloud credential | Retried through the full retry budget | Retried up to two times |
| v2.1.239 | Request denied by a policy check | Could be re-sent without streaming or on a configured fallback model | Not re-sent |
| v2.1.284 | Server error or overloaded response after thinking, before any text or tool call | Ended the turn with the error | Retried |
| v2.1.307 | Response that claims a tool call but contains none | Retried once | Retried up to two times |

**Credentials.** The two-retry limit applies to an expired or missing Google Cloud credential on Google Cloud's Agent Platform and to AWS credentials that fail to load on the machine. Claude Code discards its cached credentials, retries, and then shows the error so the user can re-authenticate right away.

**Policy denials.** An organization's administrators create the check with Inference hooks, which is a Claude Enterprise feature. The user sees an `API Error:` line carrying the denial message, which closes with the administrators' instructions or, by default, says to contact them. The request goes to neither the same model nor a fallback model again, because the denial is about its content rather than the model.

**Server errors.** In the gap after thinking, a server error gets up to two retries. Server errors, overloaded responses and request timeouts that arrive before any of the response has streamed are retried too.

**Missing tool calls.** Each retry asks Claude for the tool call. If both fail alike, the turn ends with `The model's tool call could not be parsed (retry also failed).`, and sending another message tries again.